**Did the provider setting actually arrive?**

After editing a service unit, Kofi logs in to the host over SSH and prints his environment to see whether sessions now use Google Cloud's Agent Platform. That proves nothing, because his shell is a different process from the session. In Claude Code self-hosted environments (public beta, Team and Enterprise plans), the check happens inside a session. He starts one in the environment and asks Claude to run:

```bash
env | grep -E 'CLAUDE_CODE_USE_(BEDROCK|VERTEX)'
```

A line setting `CLAUDE_CODE_USE_BEDROCK` or `CLAUDE_CODE_USE_VERTEX` to `1` shows that the variable arrived, and empty output means neither did. Kofi sees both. In that case Claude Code uses Amazon Bedrock, so he removes the leftover Bedrock variable and restarts the runner.

The command reveals configuration, not traffic. His cloud account's metrics or request logs confirm the requests themselves.